**Matching replies to the tickets that prompted them**

Priya builds a support dashboard on the TypeScript Agent SDK. Staff send Claude Code questions about open tickets, and she pairs each answer with its question by arrival order. She wants a more dependable link.

The `user_message_uuid` field provides one. It appears on `SDKResultMessage`, the result of a turn, and on certain reply frames. Its value is the `uuid` of the `SDKUserMessage` the turn is answering, echoed back so an application can match Claude Code's reply to the message it sent.

The echo depends on Priya's code. The `uuid` field on a user message is optional, and Claude Code echoes a `uuid` only when the message has one. She sets `uuid` on every message she wants to track, stores it beside the ticket, and looks the ticket up from `user_message_uuid` when the reply arrives.